**No trial run for a Claude account move**

Working as a grant writer at a nonprofit, Leila has hundreds of chats in her personal Claude account. Her plan is to send a dozen work chats to the nonprofit's Claude Team workspace, see how it goes, and undo it if she dislikes the result.

Moving a personal account into a Team or Enterprise organization doesn't work that way. She can't pick which chats move, and the move can't be reversed. Not everything moves, either. Asking an admin wouldn't give a different result, since a self-started migration and an admin's domain claim (Enterprise only) move the same content.

She can look before committing. The last screen before confirmation lists what will and won't move from her account, and nothing changes until she clicks "Move now." She should read that list and save what she wants to keep first.